**Could we leave the Compliance API off during load testing and enable it afterward?**

*It's an Enterprise Frontier Safeguards workspace, and I figured that setting could wait.*

Have it on from the start. Any request sent to an Enterprise Frontier Safeguards (EFS, beta) workspace while the Compliance API is off has no Transcript, the readable record your team uses for review, so your team can't review that request later. Check that the Compliance API is on before you send requests, and keep it on.

Accepting the EFS terms on Claude Platform turns the Compliance API on for your organization, and you can't turn it off yourself in a Claude Console organization that has EFS. Still confirm the setting before the first request.